**auxi: Claude inside an open PowerPoint deck**

auxi is a plugin listed in the Claude marketplace on claude.com. It lets Claude work directly in the PowerPoint presentation that a user has open, and the link between Claude and the deck is the auxi add-in for PowerPoint. The listing sums up the plugin's purpose in one line: "Check brand compliance, insert bios, tombstones and library slides, and generate new slides in PowerPoint with auxi."

The work described in the listing falls into three kinds. The first concerns brand. Claude can compare a deck with the organization's brand guidelines and then correct fonts and colors that are off-brand. The second draws on material that the organization already keeps: team bios, deal tombstones and slides can be inserted into the deck from the organization's content library. The third concerns the story a deck tells and the slides it still needs. Claude can review a deck's storyline and draft new slides with Darwin, a name that also appears as the prefix of several of the plugin's tools.

All of this depends on conditions on the user's side. The plugin requires an active auxi license. It also requires Microsoft PowerPoint with the auxi add-in installed, running and signed in, and a presentation has to be open. Insertion from the library carries one further condition: bios, tombstones and library slides can be inserted only when an admin has set up the organization's content library in auxi.